**Q: What is Claude supposed to do under the `/written-consent` skill if it isn't sure what a state's consent rule says?**

It is supposed to flag the uncertainty for attorney verification rather than state a rule it hasn't confirmed. That instruction comes from the step of the corporate-legal `/written-consent` skill, in Anthropic's claude-for-legal repository, that confirms written-consent rules for the company's state of incorporation. The same step tells Claude to cite the controlling statute section and any charter or bylaw provisions it relies on. It also tells Claude to verify currency, meaning that the rule is still up to date, because state corporate codes are amended regularly.